**Two empty bubbles before the real answer**

Sofia's build assistant runs three test suites in the background. They finish within moments of each other, and her interface shows two blank messages followed by one summary of all three suites. She suspects two replies were lost.

Nothing is missing. When several background tasks finish close together, Claude Code can answer their notifications in a single turn. The Python Agent SDK still yields one `ResultMessage` per notification, in order, and each has an `origin` whose `kind` is `"task-notification"` (`origin` requires SDK 0.2.137 or later). Every one except the last has `num_turns` equal to `0` and an empty `result`. The last carries the turn that answers them all. Sofia can skip the empty ones by checking those fields together.

```python
def is_placeholder(msg):  # msg is a ResultMessage
    kind = msg.origin["kind"] if msg.origin else None
    return kind == "task-notification" and msg.num_turns == 0 and not msg.result
```